# How to Prepare a Notebook for the Claude and MongoDB RAG Tutorial

These steps set up the Python environment used by the Claude Cookbook tutorial "How to build a RAG system using Claude and MongoDB" (March 6, 2024). RAG stands for retrieval-augmented generation, in which Claude models answer from context retrieved out of a database.

**1. Collect the credentials.** The tutorial lists three:

- a Claude API key
- a VoyageAI API key
- a Hugging Face access token

**2. Install the libraries.** One notebook cell installs all five packages:

```python
%pip install pymongo datasets pandas anthropic voyageai
```

The first package on that line, `pymongo`, is PyMongo, the Python toolkit for MongoDB. It is what lets the notebook interact with the MongoDB database.

**3. Import the secrets helper.** The tutorial reads environment variables that are stored in Google Colab secrets. The `userdata` module gives access to them, and it is imported from `google.colab`:

```python
from google.colab import userdata
```

**4. Read a secret by name.** With the import in place, the tutorial fetches the Hugging Face token and builds the VoyageAI client like this:

```python
hf_token = userdata.get("HF_TOKEN")

import voyageai
vo = voyageai.Client(api_key=userdata.get("VOYAGE_API_KEY"))
```

The strings `"HF_TOKEN"` and `"VOYAGE_API_KEY"` are the names under which the notebook looks up those two credentials, so store the Hugging Face token and the VoyageAI key in Google Colab secrets under those names before running the cells.